**Manual MCP tunnel renewal: do I need a new private key, and how long does the new cert last?**

Reuse the key you have. The manual renewal for MCP tunnels on Claude Platform (research preview, Docker Compose, no programmatic access) builds a certificate signing request from `data/tls.key`, then signs it with your existing CA for 90 days. From inside `mcp-tunnel/`:

```bash
export TUNNEL_DOMAIN=YOUR_TUNNEL_DOMAIN_HERE
openssl req -new -key data/tls.key -out /tmp/server.csr \
  -subj "/CN=${TUNNEL_DOMAIN}"
openssl x509 -req -in /tmp/server.csr \
  -CA data/ca.crt -CAkey data/ca.key -CAcreateserial \
  -out data/tls.crt -days 90 \
  -extfile data/tls.ext
```

The first line matters in a fresh shell, because the subject is built from `TUNNEL_DOMAIN`. The signing step writes over `data/tls.crt` and takes its extensions from the `data/tls.ext` file created at install.